**One place for keys, teammates, billing and experiments**

A team starting out with the Claude API has several setup jobs. Someone has to generate an API key, colleagues have to be added as users, billing has to be arranged, and people may want to try Claude out, which they can do on the Workbench. Anthropic's Commercial Terms of Service apply to the API access involved. All four of these jobs are done in the same product, the Claude Console.